A game studio wants an agent to run asset-conversion scripts. Those scripts already work on a build machine the studio has spent years setting up, and nobody wants to recreate that setup elsewhere. The studio has no interest in writing its own agent loop either.

Claude Managed Agents has an option for this. Ordinarily Anthropic runs the agent loop and provisions a sandboxed container for each session (a single run of the agent), and the agent's tools execute in that container. With a `self_hosted` environment, the tools execute on the developer's own worker instead.

The choice belongs to the environment config, which defines where the agent's tools run. The studio still supplies an agent config with the tools, skills, model and system prompt, and pairs it with a `self_hosted` environment so that the tool execution happens on the studio's worker.